# Credential inventory for a team running workers on two clouds

A team uses self-hosted sandboxes in Claude Managed Agents (beta) through both Claude Platform on AWS and Claude Models on Google Cloud (Anthropic managed). On each platform an environment worker, the process that claims queued sessions and runs the agent's tool calls, needs an identity. So do the developers who call the API from their laptops. The inventory has three entries.

**Entry 1: the AWS worker's IAM principal**

- Managed policy to attach: `AnthropicSelfHostedEnvironmentAccess`.
- Additional grant: the AWS Security Token Service actions `sts:GetWebIdentityToken` and `sts:TagGetWebIdentityToken`, both placed in a policy that the team authors.

**Entry 2: the Google Cloud worker's identity**

- Credential type: Google Cloud credentials, used by a worker that the team wrote itself.
- Role: `roles/claude.user`, granted on the project. It includes every permission that a worker needs, so a second role isn't required for the worker's job.
- Handling: the credentials must stay out of reach of the agent's tool calls.

**Entry 3: developer machines**

- Purpose: creating sessions and reading queue stats.
- Credential type: the credentials of the platform being called. A developer working against the AWS deployment uses that platform's credentials, and one working against the Google Cloud deployment uses that platform's.
- Not used: a Claude API key. It plays this role on the Claude API, but on these two cloud platforms the platform credentials replace it.

A setup script copied from a Claude API project, which expects a Claude API key on the developer's machine, needs its authentication changed before it works for entry 3.